# Timeline: the first hour after a Claude Enterprise sign-out call

The effects of `POST /v1/organizations/users/{user_id}/sign_out` do not all arrive at the same moment. This beta Admin API endpoint signs a Claude Enterprise member out of Claude everywhere without removing them, and it needs a key with the `write:members` scope.

**When the response arrives.** A 200 says the sign-out completed. Two side steps fall outside that confirmation: clearing the record of browsers where the person skipped two-step verification, and removing their push-notification registrations.

**At once, almost always.** OAuth tokens issued for the calling organization stop working, whether Claude Code or a third-party app holds them. Those apps must sign in again.

**Usually within a minute.** The registrations that let Claude notify the person's phones, desktop apps, and browsers are removed asynchronously. In rare cases this takes longer. The registrations belong to the person's account, not to the organization.

**Up to 5 minutes.** A sign-in that was already under way can finish during the request or as late as 5 minutes afterward. Look in the audit log export or the Activity Feed, and send the request again if either shows the person signing in after it. Neither records sign-ins to apps such as Claude Code, so if the person was signing in to one of those, resend once 5 minutes have passed.

**Within one hour.** This is the outer limit for one of the organization's OAuth tokens to stop working. Tokens issued to the person's account rather than to an organization have no such deadline, because the request can't end them.

A second call at any point on this timeline is safe. It ends any session, trusted device, or OAuth token the person has gained since the first call, and it returns 200 even when it finds nothing to end.